**Dropping the shared key after the gateway moves to Microsoft sign-in**

A solar panel installer's quoting agent reaches its models through a company-run gateway. The platform team has retired shared keys, and the gateway now validates Microsoft Entra ID tokens against its own app registration. The agent's self-hosted Claude Managed Agents server still has a `credentials` block that reads a key from an environment variable.

The `azure` credential supplier covers this case. With `inference.provider` set to `gateway`, the developer swaps in this block:

```yaml
inference:
  credentials:
    supplier: azure
    azure: { scope: "api://11111111-2222-3333-4444-555555555555/.default" }
```

For `scope`, take either the application ID URI or the application ID of the gateway's registration and append `/.default`. No other resource belongs in this value. The token goes to the gateway, so a token issued for some other resource would allow whoever runs the gateway to act as the server at that resource.